A wedding photographer has written a few paragraphs about the couples he wants to reach before the spring season. He would like that text turned into an actual ad campaign, but he worries about an assistant changing his account without asking.

Opus Growth, a plugin in the Claude marketplace, addresses both points according to its listing. It turns a user's brief, meaning the written description of what the campaign should do, into a campaign on Google Ads, Meta Ads, Microsoft Advertising, TikTok Ads or LinkedIn Ads. Nothing is applied straight away: the listing says every change is shown as a preview and applied only after the user confirms. The photographer would give his brief, read the preview of the proposed campaign, and confirm it before anything changes in his account.